Month end is approaching, and a fund accountant has a list: confirm the costing run finished, fix token prices in bulk, record a write-down, and hand a report to his manager. He wonders whether one tool in Claude Code can handle all of it against TRES Finance.

The tres-cost-basis skill in the TRES Finance plugin lists these capabilities:

- check cost basis calculation status
- view or change the strategy, meaning the costing method
- trigger recalculation
- review financial issues
- manage reevaluations and impairments
- set bulk fiat prices
- configure spec-ID lot disposal rules
- view per-asset cost basis results
- export cost basis reports

Each item on his list maps to one of these. The skill tells Claude to follow the operation that matches the user's request, so he can ask for the status first, then the prices, the impairment and the export. The TRES Finance MCP connector is required.